**A script before every shell command**

Samir, a bioinformatics researcher, lets Claude Code run shell commands against his analysis folders. He wrote a small script, `check-bash.sh`, and has been pasting "run my check first" into each prompt. He wants it to run every time without the reminder.

A hook handles this. Hooks run your own commands at points in Claude Code's lifecycle, and this one fires before every Bash tool call. Samir adds it to `settings.json`:

```json
{
  "hooks": {
    "PreToolUse": [
      {
        "matcher": "Bash",
        "hooks": [
          { "type": "command", "command": "~/.claude/hooks/check-bash.sh" }
        ]
      }
    ]
  }
}
```

`PreToolUse` is the event, `"matcher": "Bash"` picks out Bash tool calls, and the `"command"` entry names the script to run. The `hooks` key is allowed in any settings file, so Samir can use his user file, `~/.claude/settings.json`.